**Q: Cost modeling question. On precisely which request does a turn-scoped system message stop counting toward input tokens, and does the saving hold?**

It stops on the first request in which a `role: "user"` message appears after it. A turn-scoped message is a `role: "system"` message with `clear_at: "next_user_message"` in the Claude Messages API (beta, header `mid-conversation-system-clear-at-2026-08-21`). Once a later user message exists, including one holding only `tool_result` blocks, the message is cleared. It renders nothing and adds no input tokens on that request and on every request after it.

Clearing doesn't remove the entry from the array. It remains in `messages` as part of the history, and you should keep resending it verbatim rather than dropping or rewriting it.